Pinning a custom skill on a Managed Agents agent means setting the skill reference's `version` field to a specific version number instead of `"latest"`, which raises the question of what versions the skill has. The Claude Platform Skills API answers it per skill: put the skill's ID into `/v1/skills/{id}/versions` and send `GET`. The name of that operation, `GET /v1/skills/{id}/versions`, is List Versions.